Recalling what was said to a particular person or company, checking the action items from a call, and pulling up context from an earlier meeting all depend on searching old conversations. One Claude marketplace listing says that its plugin supports these tasks inside Claude Code, with a search that covers a user's entire conversational history. The plugin that the listing describes is Circleback.